**StockPilot workshop: which principles does each change get tied to?**

There are four: compute-over-context, typed-contract, policy-as-skill and scope. They appear in the `.claude/CLAUDE.md` file of the StockPilot workshop, the Code with Claude 2026 session on decomposing an inventory agent, found in the agent-decomposition folder of anthropics/cwc-workshops. That file instructs Claude Code to explain a change before editing when a learner asks for something like "do step N" or "fix this." The explanation is meant to be one short paragraph covering three things: the problem with the current state, what the change will do, and which of those four framework principles the change maps to.